**Worked example: using a Skill and looking up connectors in Claude for PowerPoint**

Mira is finishing a quarterly presentation. She has Claude for PowerPoint open and is signed in with her Claude account directly.

While she asks for help with her slides, she doesn't have to name any Skill. A Skill is a reusable task recipe, and in the Claude for M365 add-ins (Excel, PowerPoint, Word, and Outlook) Claude applies relevant ones automatically based on what she is doing.

Later she wants a specific Skill, so she invokes it herself. She types `/` in the sidebar, and a list appears with the Skills available for PowerPoint. Skills that aren't relevant to PowerPoint are left off this list. She selects this one:

```
/deck-check
```

Next, Mira wants to know which external tools could give Claude context from outside the deck. That is the job of connectors, which are found in a different place from the `/` list. She clicks the **+** button below the chat input and selects **Connectors** to view the options. The same button and menu item work in every Claude for M365 add-in.

Her colleague Tomas uses Claude for PowerPoint through Amazon Bedrock. On a third-party platform like that one (Google Cloud Vertex AI, Microsoft Foundry, and LLM gateways are others), Skills from his Claude settings aren't available. He can use built-in skills, skills his admin provides, and skills he uploads.